A doctoral student in immunology is about to upload draft chapters and experimental results to an AI tool for the first time. He pauses, realizing he has not decided what role he wants the AI to play or which of his files he is happy to hand over. So far he has been deciding case by case, in the moment.

The "Lay the groundwork" section of AI Fluency for Scientists, a beta course on Claude Academy, deals with this stage. It has learners develop a plan before giving an AI their work, covering how they will collaborate with it and what data they feel comfortable sharing. On finishing the section, the student will understand different approaches for collaborating with AI and will have his own rules for what he wants to share.